**The `parentSettingsBehavior` key**

`parentSettingsBehavior` is an admin-tier key in Claude Code that accepts one of two values, `'first-wins'` or `'merge'`. It lets administrators opt the SDK's `managedSettings`, known as the parent tier, into the policy merge. The key was added in Claude Code 2.1.133, which was released on May 7, 2026.

```
parentSettingsBehavior: 'first-wins' | 'merge'
```